**Pylon credential preset in Claude Tag**

The Pylon credential preset, one of the presets in Claude Tag access bundles, was changed with the Claude Code 2.1.277 release on September 18, 2026. After the change, admins could point the preset at Pylon's EU host. The update was listed among that release's Claude Tag changes.